During a cleanup of a recipe app's license-checking helper, someone renamed the GitHub connection in one line of Java and missed a second line that still used the old label. The reviewer asks why the label appears twice at all.

With Claude Managed Agents (beta), an agent that declares an MCP server, an outside tool server, also adds an MCP toolset for that server. The declaration gives the server a name, and the toolset refers to it with `.mcpServerName(...)`, so both lines carry the same string. In the Anthropic Java SDK, the two classes come from one package, `com.anthropic.models.beta.agents`.

```java
import com.anthropic.models.beta.agents.BetaManagedAgentsMcpToolsetParams;
import com.anthropic.models.beta.agents.BetaManagedAgentsUrlMcpServerParams;

// both calls on AgentCreateParams.builder()
.addMcpServer(BetaManagedAgentsUrlMcpServerParams.builder()
    .name("github")
    .url("https://api.githubcopilot.com/mcp/")
    .build())
.addTool(BetaManagedAgentsMcpToolsetParams.builder()
    .mcpServerName("github")
    .build())
```

The fix for the helper is to put `"github"` in both places. Neither call carries credentials, which are kept in a vault.